**Client authentication survives the invoiced-billing exemptions**

Client authentication is a requirement that stays when an organization on invoiced billing publishes a Linked billing app, a feature of the Claude Platform OAuth beta. Invoiced billing means Anthropic invoices the organization for API usage and no prepaid credits are bought. It removes three requirements: proving a domain, having a homepage, and meeting the rule for redirect URIs. Client authentication is not among them, so set it up before clicking **Publish app** in the Claude Console.